**Choosing where to enable a Claude Code plugin**

Pick the location for an `enabledPlugins` entry by who it should reach. For yourself everywhere, use `~/.claude/settings.json` (`user`). For all who clone a repository, use `.claude/settings.json` (`project`). For yourself in one repository, use `.claude/settings.local.json` (`local`). For one session, pass `--settings` at launch (`flag`). Managed settings (`managed`) and directories passed with `--add-dir` complete the six sources. When they disagree, `managed` ranks highest, followed by `flag`, `local`, `project`, `user`, and finally `--add-dir`.